A bakery chain's supply bot handles only the first lookup in each reply and has no clear rule for when to stop. Its developer needs a loop that answers every request and ends at the right moment.

For a thinking agent on the Claude API, `stop_reason` supplies the rule. In this Python SDK loop, `send()` calls `client.messages.create` with claude-opus-5-6, adaptive thinking, the tool and `messages`, and `RECORDS` is a dict of records:

```python
while True:
    response = send()
    messages.append({"role": "assistant", "content": response.content})
    if response.stop_reason != "tool_use":
        break
    results: list[ToolResultBlockParam] = [
        {
            "type": "tool_result",
            "tool_use_id": block.id,
            "content": RECORDS.get(str(block.input["id"]), "Not found"),
        }
        for block in response.content
        if block.type == "tool_use"
    ]
    messages.append({"role": "user", "content": results})
```

Every `tool_use` block gets its own `tool_result`, matched through `tool_use_id`, and all of them travel in one user message. The response is appended whole, because edited or rebuilt thinking blocks cause a 400 error.